**Measuring how related two texts are**

To estimate how closely two pieces of text relate to one another, each can be turned into a vector of floating point numbers and the distance between the vectors measured, commonly with cosine similarity. The closer the vectors lie, the more related the texts are predicted to be. These vectors are called text embeddings, and Anthropic describes them this way in `how_to_create_embeddings.md`, a guide in the `third_party/VoyageAI` folder of the Claude Cookbooks repository.